Creating a Claude API organization webhook endpoint (beta) without listing any event types is rejected, and so is a request whose `url` fails the endpoint field rules. Both return status `400` with a message that says what is wrong, so read it before changing the request. An organization that has no default workspace, the place where Anthropic stores these endpoints, gets a `400` too.